A touring theatre company uses an agent to cost out a season. When a tour is cancelled, the manager wants its session gone right away, even though background work for that tour is unfinished. The session reports `idle`, so the developer assumes removal is safe.

On Claude Managed Agents, that status is not sufficient while a workflow run is open. `sessions.archive()` or `sessions.delete()` might return a 400 on the idle session, and an archive that does go through ends the run.

There are two ways to close the runs beforehand: ask the agent to stop them, or wait until each has ended. For a cancelled tour, asking the agent to stop suits the goal. For a tour whose figures are still wanted, waiting does. Only after that, and with `sessions.retrieve()` showing a status other than `running`, should the client archive or delete.